A label containing `%20` that is delivered to the Claude for M365 add-in in a bootstrap response or an ID token claim stays `%20`, because the add-in does not percent-decode values from those two channels and uses them exactly as given. Write the real characters there. The manifest URL follows the opposite rule: a space, `&`, `#`, `+`, or `%` inside a value has to be percent-encoded. Both rules concern `otlp_resource_attributes`, the key that adds custom attributes to the OpenTelemetry resource of data sent to your own collector.